Follow one agent tool call through self-hosted Claude Managed Agents on Kubernetes. A shell or file tool runs in a worker, and that worker lives in a sandbox pod belonging to one session only. The pod was assigned by the dispatcher, which learns about work by polling the server. That dispatcher comes from the `cma-sandboxes` chart. The server it polls comes from the `cma-server` chart, which runs two servers behind a Service and also applies the database schema.